A few dozen notes per call is roughly the ceiling when note text is passed inline through the `args` of the `extract-batch.js` workflow. Past that size, Claude runs a script that loads files from a notes directory in trusted code, launches a tool-disabled extraction for each note under the same rules, and writes `records.jsonl`, after which work resumes at the validation step. The command belongs to clinical-note-extract, a skill in Anthropic's anthropics/healthcare repository:

```
bun <this skill dir>/scripts/batch.ts <notes-dir> <schema.json> records.jsonl
```